**Nothing to edit yet**

It is day one of a project at an airline catering company: connect the menu-planning server to Claude Enterprise from a network where everything exits through a gateway. The engineer wants to enter the gateway's address somewhere, but the install directory is empty.

For a new MCP tunnel install, forward proxy preparation comes before the Helm setup or Docker Compose setup begins. That covers getting the address of a proxy that allows connections to Anthropic, a path for image pulls, and an IP allowlist entry if the organization has an allowlist.

The address itself is set as `HTTPS_PROXY` in the install's own files: `values.yaml` on Helm, `docker-compose.yaml` on Docker Compose. While those files are unwritten, the address-setting step is skipped. Someone with a running stack or a failed setup already has them and should have them at hand, including `.env` on Docker Compose.